# Worked example: a light under the pointer in a Claude Code shader file

The goal is the shader file, in TypeScript, for a Claude Code mod that draws a light on the Desktop app's Code tab backdrop. The file is named by a `Shader` element, available in Claude Code v2.1.326 or later, and runs on the GPU.

```typescript
import {
  length, max, min, picture, pointers, shader, smoothstep, vec2, vec3, vec4,
} from 'claude-code/shader'

const glow = picture(pixel => {
  let light = 0
  for (const pointer of pointers) {
    const near = smoothstep(200, 0, length(vec2(pixel.point - pointer.at)))
    const fade = min(pointer.age * 4, 1) * (1 - pointer.gone)
    light = max(light, near * near * fade)
  }
  const alpha = 0.7 * light
  return vec4(vec3(0.25, 0.55, 1) * alpha, alpha)
})

export default shader({ passes: [glow] })
```

Claude Code supplies `claude-code/shader`. The function given to `picture` is called for each pixel and returns its color. `shader` runs its passes in order, and here there is one.

The loop is where movement is read, since moving the pointer doesn't fire the mod's `ui.pointer` event. `pointers` holds the mouse, each finger, and any pointer that lifted in the last second. The expression `pixel.point - pointer.at` subtracts x and y in points but is typed as a plain number, so `vec2()` turns it back into a position.

`fade` rises over a quarter second, then falls as `gone` counts from 0 to 1. A mouse resting for half a second counts as lifted, so the light fades when you stop.

Two variations build on this. Replacing `fade` with `pointer.down * (1 - pointer.gone)` gives a press effect, `1` while pressed and then fading, with no mod state involved. To time it from the press, check all pointers for `down` at `1` and read `age`, because a press is a new pointer and isn't always first. For motion that needs no pointer, import `time`, the seconds since the shader started.